Opening the connection, completing the TLS handshake, sending the request and returning the response all have to fit inside 5,000ms unless an administrator picks another value between 1 and 10,000ms. That single allowance is the verdict timeout in Inference hooks, which only Claude Enterprise organizations can use. It governs the AI security server's answers on prompts and equally on tool call frames, so neither kind gets a budget apart from the other.